**Q: I'm the approver on our contracts team. When escalation-flagger routes me a borderline term, what will the draft tell me, and what's left for me to do?**

For an uncertain term, the escalation-flagger skill in Anthropic's claude-for-legal commercial-legal plugin calls for two additions to the draft. It flags the specific question you need to decide, and it explains why the skill couldn't confidently place the term inside the playbook's fallback. Resolving that uncertainty is your job. The skill's wording is "The approver narrows; the skill does not." An uncertain term here means one that is ambiguous, novel, or inside the fallback range only by a stretched argument.